An `enforcement_actions` entry on a Claude API user profile stands for one open enforcement action and has five fields. Its `id` identifies the action, and its `type` is either `restriction` or `ban`. The `reason` field gives the reason, `opened_at` is the time the action opened, and `expires_at` holds either a time or `null`. Requests whose `anthropic-beta` header has `user-profiles-2026-09-04` or an earlier user profiles beta don't get this list in the response.